A procurement coordinator spends her mornings copying delivery dates from a vendor's website into another window, then writing to suppliers about mismatches. She asks how much of that chain one automated session could cover. Anthropic's case study of Duvo describes what a single run of one of Duvo's Claude-based agents might include. The agent logs into a supplier portal and extracts delivery status for 50 purchase orders. It cross-references those against SAP and identifies discrepancies. It then checks contract terms and decides whether to escalate or auto-correct. Finally it sends follow-up emails and logs the outcome. All of these steps can happen in one session. In Duvo's system, high-risk actions still require human approval.